Matthew Quan, the enterprise growth lead at the sales outreach platform Clay, described the company's aim in Anthropic's case study: "We're automating the mundane. 80% of Sales work today is manual, laborious, data work." He argued that in the era of AI, people can concentrate on truly human, creative work while the data work is left to AI.